The CLAUDE.md Management Plugin is a plugin kept at `plugins/claude-md-management` in Anthropic's `claude-plugins-official` GitHub repository, which is also the plugin marketplace for Claude Code. It provides tools to maintain and improve CLAUDE.md files, the files that serve as a project's memory. Its README names three jobs for it: auditing the quality of those files, capturing learnings from a session, and keeping project memory current.